A freelance media buyer named Tomás has a furniture client with a new range to promote on Snapchat. The client has supplied still photos and short clips, and wants several ad formats set up from scratch. Tomás would like help with the build but insists on seeing everything before anything is altered.

Snapchat Ads by Markifact, a plugin in the Claude marketplace, addresses both points. It works through what Markifact calls its Snapchat Ads MCP, which, according to Markifact's listing, builds campaigns and ad squads, along with four kinds of ad: image, video, story and collection. Tomás's photos and clips could therefore go toward whichever of those formats the client picks. On his second concern, the listing says: "Every change waits for your approval." Each campaign, ad squad or ad that the tool builds is a change that Tomás approves first.